**Q: I noticed DeepMind, Inflection and Adept aren't among the AI starter companies in the S&P Global funding-digest skill. That's deliberate, isn't it?**

Yes. The skill's Sector Seed Companies Reference, in anthropics/financial-services, lists all three as excluded and says not to use them as seeds, the companies that start a sector search. Each has a stated reason. According to the reference, Inflection AI's core team was absorbed by Microsoft in March 2024, and Adept AI was largely absorbed by Amazon in 2024. For both, historical funding rounds exist but there is no new activity. DeepMind is excluded because it is a subsidiary of Alphabet and has no independent funding rounds.